Searching the Anthropic Go SDK for a "permission denied" type, the author of a freight-customs form filler comes up empty. The service charges each shipper's Claude organization and has to tell refusals apart.

Go has a single type, `*anthropic.Error`, for every HTTP status. To handle a refusal from Claude Platform OAuth linked billing (beta), check `StatusCode`, then read `ErrorCode()`:

```go
var apiErr *anthropic.Error
if errors.As(err, &apiErr) && apiErr.StatusCode == 403 {
	log.Println(apiErr.ErrorCode())
}
```

The other Anthropic SDKs have a class per status, and each class covers every error with that status. Catching the class therefore isn't the last step. Read the code from `error_code`, which is spelled `errorCode` in TypeScript, `ErrorCode` in C#, `errorCode()` in Java and `getErrorCode()` in PHP.